"Which lifts are open, and how deep is the snow?" a guest asks a ski resort's concierge app. Claude, called through the Claude API, requests both lookups. The app replies with a friendly note followed by the lift status alone, since the snow sensor was offline, and the request is rejected with `tool_use ids were found without tool_result blocks immediately after`.

Two rules were broken. Each `tool_use` block (a tool call in the assistant response) needs its own `tool_result` block in the next user message, so the snow lookup's ID has to be answered too. In addition, a `tool_result` must be the first content block of that message. Either mistake triggers the error. Rebuild the message with both `tool_result` blocks, one per `tool_use` block, and put them ahead of any text.